# Troubleshooting: missing or truncated text from Claude Haiku 5.5

These symptoms show up in Messages API code that moved from Claude Haiku 4.5 to Claude Haiku 5.5. Several have a single origin: Claude Haiku 5.5 runs adaptive thinking even when a request has no `thinking` field. Sending `thinking: {"type": "disabled"}` is what turns it off.

**The first content block contains no answer.**
A Claude Haiku 5.5 response can open with thinking blocks, the content blocks that hold reasoning, whether or not the request set `thinking`. Code that treats position zero as the reply reads the wrong block. Inspect each block's `type` field and select on that. When returning tool results, include the `thinking` blocks exactly as received.

**The response ends with `stop_reason: "max_tokens"` and has no text.**
Thinking draws on the same `max_tokens` allowance as the answer, so a small limit can run out before Claude Haiku 5.5 writes anything visible. Raise the limit, or set a lower level in `output_config.effort`.

**The answer starts but is cut short.**
Claude Haiku 5.5's tokenizer fits less text into a given number of tokens, so a limit tuned for Claude Haiku 4.5 might clip output of the same length. Higher `usage` and token counting numbers for unchanged text have the same cause. Recount with `model` set to `claude-haiku-5-5`, and redo cost estimates with its prices, including the higher ones for long prompts.

**Thinking blocks arrive blank.**
That is the default on Claude Haiku 5.5: the `thinking` field is empty and only a `signature` is present. To get summarized thinking like Claude Haiku 4.5 returned, request it:

```json
{
  "model": "claude-haiku-5-5",
  "max_tokens": 16000,
  "thinking": { "type": "adaptive", "display": "summarized" },
  "messages": [{ "role": "user", "content": "..." }]
}
```